**Q: I sent SIGTERM to a Claude Code self-hosted runner with a 30-minute deferred shutdown, and now I'm impatient. Am I stuck for the full half hour?**

Not necessarily. A runner using `--defer-shutdown-max-min` (Claude Code v2.1.238 or later) exits 0 as soon as no sessions remain on it, at any stage, so it may finish early by itself.

To cut the wait short, send a second signal during the first two stages: the deferral minutes, or the post-release grace that follows them (75 seconds at defaults). That starts the drain, the runner's graceful shutdown, immediately. Be careful with further signals. Once a drain is under way, the next signal force-exits the runner and skips whatever remains of the drain. Self-hosted environments are in public beta on Team and Enterprise plans.